**The name `mcp-tunnel` in Claude Enterprise repair commands**

`mcp-tunnel` is the name that Helm commands assume in the Claude Enterprise MCP tunnel repair procedures, together with `values.yaml`. An install that has another install name substitutes it for `mcp-tunnel` in each step and command, linked pages included. Docker Compose commands assume the install's deployment directory as the place to run. Argo CD and `kubectl apply`, Kustomize included, fall back to the Helm instructions wherever the tool has none of its own. All of these rules hold unless a step says otherwise.